**`delegation_count` and `remote_compute_job_count` in `science_metrics`**

`delegation_count` reports the number of delegations in Claude Science sessions, where a delegation is a handoff to a specialized agent. `remote_compute_job_count` reports how many remote compute jobs were launched from Claude Science sessions. Both are per-member fields of the `science_metrics` object in the Claude Enterprise Admin API (Enterprise plans only):

```
GET /v1/organizations/analytics/users
```

Claude Science plugin use in Claude adds only to active member, session, and skill counts; other counts cover only the standalone app.